# Forum thread: "What do I put instead of `budget_tokens` on Claude Sonnet 5.6?"

**Question.** My Python contract summarizer ran on Claude Sonnet 4.6 with `thinking={"type": "enabled", "budget_tokens": 10000}`. I changed the model ID to `claude-sonnet-5-6`, and the Messages API answered with a 400:

```text
"thinking.type.enabled" is not supported for this model. Use "thinking.type.adaptive" and "output_config.effort" to control thinking behavior.
```

Which effort level equals 10,000 tokens?

**Accepted answer.** That error means the request still has a thinking budget, which Claude Sonnet 5.6 rejects. Swap the budget for adaptive thinking (the model determines when and how much to think) plus an effort level:

```python
client.messages.create(
    model="claude-sonnet-5-6",
    max_tokens=16000,
    thinking={"type": "adaptive"},
    output_config={"effort": "medium"},
    messages=[{"role": "user", "content": "..."}],
)
```

No level is the fixed equivalent of 10,000 tokens, because budgets and effort levels have no fixed mapping. The available values are `"max"`, `"xhigh"`, `"high"`, `"medium"` and `"low"`. Begin with `medium`, run your own contracts through two or three levels, and keep the one that suits the job.

**Follow-up from another user.** Two surprises tend to come next.

First, your thinking text will be gone. Claude Sonnet 4.6 defaults to `display: "summarized"`, and Claude Sonnet 5.6 does not. Add that value to the thinking configuration to get reasoning summaries and progress updates.

Second, watch `response.stop_reason` during your tests. Thinking on Claude Sonnet 5.6 is billed as output and counts toward `max_tokens`. A response can therefore finish with `stop_reason: "max_tokens"` before the model has written any text at all.